**My meeting bot posts to the whole room fine, but now I'd like it to message just one participant. What changes in the Zoom Windows Meeting SDK code?**

Two calls on the message builder change. The Windows chat example in the partner-built Zoom plugin, found in Anthropic's knowledge-work-plugins repository, passes the recipient's user ID, an `unsigned int`, to `SetReceiver` in place of 0, and sets the type to `SDKChatMessageType_To_Individual`. Here `g_chatController` is the meeting's `IMeetingChatController`:

```cpp
void sendPrivateMessage(unsigned int userId, const wchar_t* message) {
    if (!g_chatController) return;
    IChatMsgInfoBuilder* builder = g_chatController->GetChatMessageBuilder();
    if (!builder) return;

    builder->SetContent(message);
    builder->SetReceiver(userId);  // Specific user ID
    builder->SetMessageType(SDKChatMessageType_To_Individual);

    IChatMsgInfo* msgInfo = builder->Build();
    if (msgInfo) {
        g_chatController->SendChatMsgTo(msgInfo);
    }
}
```